**Connectors in the Claude Cowork deck workflow**

Connectors are how Slack and Google Drive get linked to Claude when Claude Cowork builds a deck from a user's tools. After connecting them, the user points Claude at something specific to begin from. A Slack channel works as that starting point, and so does a Drive folder or an email thread. Claude then works outward from it, pulling context from each place it finds along the way.